**When a Claude Tag plugin change list may be missing entries**

The lists of plugins added to and removed from a Claude Tag Bundle aren't always complete in the Activity Feed. For example, `plugin_ids_added` or `plugin_ids_removed` may have hit the 100-plugin cutoff, or a removed entry may not have been a valid plugin ID. Both lists may even be empty for an organization that has a customer-managed encryption key or that couldn't be checked for one. The `ccr_agent_proxy_profile_updated` event warns of such gaps by setting `plugin_ids_incomplete` to `true`. Claude Tag's API is a Claude Enterprise-only beta.